A release engineer spends her mornings switching between screens: one for build and deployment pipelines, one for open pull requests, another for the toggles that turn features on and off. Her team runs all of this on Harness, and she wants an AI agent to be able to reach the same places she does.

The Harness MCP Server is the listing in the Claude plugin marketplace that addresses this. It connects AI agents to Harness in six areas: CI/CD (continuous integration and continuous delivery), code repositories, pull requests, services, environments, and feature flags. Her pipelines, pull requests and toggles all fall within that list. To get it, she opens the listing at `https://claude.com/marketplace/plugins/harness-mcp-server` and selects "Add to Claude", a link that opens in a new tab.